**Q: We run on Google Cloud and also on Microsoft Foundry hosted on Anthropic. Could you give me the exact model list for Resumable Messages?**

One list applies to the Claude API, Claude Models on Google Cloud (both Anthropic managed and Google managed) and Microsoft Foundry (hosted on Anthropic). On these four, Resumable Messages, which continue a paused assistant turn with a resumption token, are in beta on the Messages API with the `resumption-2026-10-08` header for:

- Claude Fable 5.2, 5.1 and 5
- Claude Mythos 5.2, 5.1 and 5
- Claude Opus 5.6, 5.5, 5 and 4.8
- Claude Sonnet 5.6, 5.5 and 5
- Claude Haiku 5.5

Microsoft Foundry (hosted on Azure), Amazon Bedrock and Claude Platform on AWS have their own, shorter lists.